**Network access level in Claude Code cloud environments**

The network access level is a single setting on each Claude Code cloud environment that governs the outbound connections made by sessions running in it. Every environment has exactly one level. A newly created environment begins at **Limited** with the **Allow package managers** checkbox checked, which lets its sessions reach package registries and other allowlisted domains. Organizations with the unified HIPAA configuration applied have separate network access guidance to read first.